An atomic check scores one independent property of an output as its own metric. A Claude Platform eval that cares about accuracy, format and brevity would record `{correct, formatted, concise}` and not a single blended number, preferably with a separate judge call (one request to the grading model) per property. Such checks are more reproducible than a holistic score, easier to calibrate, and diagnostic.